A named OpenSSH client might exist on disk while Windows refuses to start it, or it might stay silent when Claude Desktop tests it. For a Windows device with `sshTransport` set to `system-openssh` and a client path in `sshClientPath`, those are the only two situations in which another client attempts the SSH connection. The client that steps in is the built-in SSH client of Claude Desktop.